Nadia, who administers Slack for a logistics firm, wants to rank channels by how many Claude tokens they consume, but a large share of usage lands in a row with no channel. Her organization is on a Claude Enterprise plan, and she calls the legacy endpoint `GET /v1/organizations/analytics/usage_report` with a `read:analytics` API key and `group_by[]=slack_channel_id`.

The `slack_channel_id` field names the Slack channel the usage came from, for example `C0123ABCDEF`. It is null in three cases: usage outside Slack, some Claude Tag (Claude in Slack) usage that has no channel recorded, and usage recorded before channel attribution was enabled. A null therefore doesn't always mean the usage happened outside Slack, and Nadia labels it "no channel" in her ranking. New integrations should use `GET /v1/organizations/analytics/usage` instead.